A size guideline in Claude Code tells Claude roughly how many agents to target when it writes a dynamic workflow, the script that orchestrates subagents. Picking `small` keeps runs to fewer agents. Claude Code passes the guideline along as advice rather than a cap, which means a prompt calling for a different scale overrides it. Whatever value you set, the runtime's own agent caps remain in force.